# Troubleshooting: Claude Code rejects or loses an MCP task

These entries are for authors of MCP servers that use the MCP tasks extension (`io.modelcontextprotocol/tasks`) to answer Claude Code's `tools/call` with a task handle in place of an immediate result.

**`Unsupported result type 'task' for tools/call`**

Check the causes in order:

1. The request did not carry the tasks extension, so a task was not allowed. Return a task only when the extension is present.
2. The answer lacks a `taskId`.
3. The `status` is missing or is something other than `working`, `input_required`, `completed`, `failed` or `cancelled`.
4. The user runs a Claude Code version before v2.1.317, and the answer left out `createdAt`, `lastUpdatedAt` or `ttlMs`, or set `pollIntervalMs` to `null`. Later versions tolerate this. To cover the older ones, send all three fields, and make `pollIntervalMs` a number or omit it.

**`MCP server "<name>" returned a malformed task handle for tool "<tool>"`**

An error beginning this way points at the `taskId`. It may hold up to 1,024 printable ASCII characters and no spaces. Versions before v2.1.332 allowed only 128 characters, so stay within 128 to support them.

**A running task is cancelled and reported as failed**

Look for an unrecognized `status` in a `tasks/get` response, the reply to Claude Code's status check. At that stage Claude Code asks the server to cancel the task and tells Claude that it failed.

**The outcome is reported as unknown**

Returning JSON-RPC error `-32602` to a status check means "unknown task ID" to Claude Code. For a background task outside the cloud, it retries for up to five minutes before reporting an unknown outcome. Cloud sessions and claude.ai chats also retry for about five minutes, then report that the server no longer knows the task.